**Tool runner methods on a thread object**

The thread helper's tool runner method creates the Claude SDK's beta tool runner on that same message thread (beta, header `message-threads-2026-08-12`). C# and Go take the tools as an argument.

```text
Python:            thread.tool_runner()
Ruby:              thread.tool_runner
TypeScript, Java:  thread.toolRunner()
PHP:               $thread->toolRunner()
C#:                thread.ToolRunner(tools)
Go:                thread.NewToolRunner(tools)
```

A runner obtained this way works on the conversation that the helper already manages.